**`results_url` and the advice to stream**

`results_url` is the property on a Message Batch at which its results are available for download; in Claude's Message Batches API it is `null` in the response that creates the batch. The Console offers the results too, provided the organization's permissions allow it. Results can be large, so the recommended approach is to stream them back rather than download everything at once.